Nadia, a QA tester, already gets command-line checks through her company proxy by setting environment variables. Now she wants to explore the same remote MCP server in the MCP Inspector's browser interface, and she expects a separate proxy screen to fill in.

Nothing extra is required. The MCP Inspector web client's backend honors the same proxy environment variables as the Inspector CLI when it connects to remote HTTP/SSE servers. `HTTPS_PROXY` and `HTTP_PROXY`, along with their lowercase forms, select the proxy, and `NO_PROXY` exempts particular hosts. She sets them in the environment that the backend runs in:

```bash
export HTTPS_PROXY=http://proxy.example.com:8080
export NO_PROXY=internal.example.com
```

No Inspector-specific flag is involved. As with the CLI, the proxy agent loads lazily, so a backend running without a proxy pays nothing for it.